The thinking `display` field is the Claude API's own means of filling the silent gap that can open a streamed response while the model thinks. It is not the only means. An application can cover the same gap from its side by showing a status line that names the tool currently in use. A voice product can instead speak a short holding phrase at the moment a tool call starts.